Long ago, a craft brewery's developer used an earlier build of the Anthropic Terraform provider to publish a skill for the stock-taking assistant. After upgrading, she tries to destroy that skill and gets an error about a safeguard she never wrote into her files.

The safeguard is the `deletion_protection` argument. Its default is `true`, and the default also covers resources created by an earlier provider build and resources brought in by import. As long as it is on, the provider stops with an error in place of destroying or replacing the resource.

`anthropic_skill` has the argument, as do resources such as `anthropic_workspace`, `anthropic_service_account` and `anthropic_federation_rule`. She can check any other type on its Terraform Registry page. Destroying `anthropic_skill` deletes the skill with all of its versions. To go ahead, she sets `deletion_protection = false`, applies that change, and destroys the skill in a later run.